The search example in Claude Platform's eval health checklist illustrates both-directions coverage. An eval that asks only "does the agent search when it should" can be passed perfectly by an agent whose policy is to search every time, since no case ever penalizes an unneeded search. Closing the gap requires the opposite question as well, "does the agent not search when it shouldn't," backed by cases in which holding off is the correct behavior.